Where does the recap live between requests? The maker of a crossword-construction helper asks this before letting the API condense long puzzle-building chats, half expecting to fetch saved summaries from a server.

Threshold compaction, in beta on select models, has the Messages API summarize older context at a token threshold. Its server-side results are returned and round-tripped statelessly through the API response: the summary comes back as a `compaction` block, and the app sends it again with the next request. In Python, appending the full content does that:

```python
messages.append({"role": "assistant", "content": response.content})
```

On data handling, the feature is eligible for zero data retention, with restrictions that apply to Covered Models. It is not HIPAA eligible. These terms cover `/v1/messages` with `context_management`, the request field that holds the `compact_20260112` edit sent alongside the `compact-2026-01-12` beta header.